**`skillOverrides` in Claude Code: is it just on/off, or is there something in between?**

There are four states. Each key in the setting is a skill name, and its value decides what Claude sees and whether the skill shows in the `/` menu:

- `"on"`: Claude gets the name and description, and the skill is in the menu.
- `"name-only"`: Claude gets only the name, and the skill is in the menu.
- `"user-invocable-only"`: the skill is hidden from Claude but stays in the menu.
- `"off"`: the skill is hidden from Claude and from the menu.

Any skill you don't list counts as `"on"`. Skills from plugins installed from a marketplace ignore this setting and are managed through `/plugin`.